**Q: Anthropic makes Claude, so I figured Anthropic also operates the Claude service I see in Google Cloud's Agent Platform. True?**

Not for the offering called Claude Models on Google Cloud (Google managed). Google operates that one, and it is part of Google Cloud's Agent Platform. That shapes the starting requirement too: you need a Google Cloud project that can use Agent Platform, and Google Cloud's "Anthropic Claude models on Agent Platform" page has the setup steps.

Keep in mind that Claude has two Google Cloud offerings, and the Google managed one is only one of them. Anthropic's "Claude Models on Google Cloud" page compares the pair and explains how to tell which you are using. Once the project is ready, you can call Claude with the Anthropic SDK or with cURL.